**Swapping Docker for another sandbox launcher**

Replacing Docker in a Claude Managed Agents (beta) spawn script calls for care with environment variables. Handing over everything in the script's environment would include the environment key, which gives access to every session in the environment. The worker inside the sandbox authenticates with the work item's secret instead, so five variables are enough. Copy exactly those that the example's `docker run` command names with `-e`:

```bash
exec docker run --rm -e ANTHROPIC_SESSION_ID -e ANTHROPIC_WORK_ID \
  -e ANTHROPIC_ENVIRONMENT_ID -e ANTHROPIC_BASE_URL -e ANTHROPIC_WORK_SECRET \
  -v "/host/outputs/$ANTHROPIC_SESSION_ID":/workspace your-image
```